**Handover memo: the extended thinking service you are inheriting**

Welcome to the summarizer. It calls Claude Opus 4.5 (`claude-opus-4-5-20251101`) with extended thinking, the setting that fixes a thinking budget through `budget_tokens`. Here is what I wish I had known in my first week.

*Its status.* Extended thinking is deprecated. It exists for earlier Claude models and is meant for places where adaptive thinking isn't available. Besides our model, it is supported on `claude-haiku-4-5-20251001`, `claude-sonnet-4-6`, `claude-opus-4-6` and `claude-mythos-preview`.

*Where it can run.* We call the Claude API, where the feature is stable. If the team changes hosts, it is also stable on Amazon Bedrock, Amazon Bedrock (bedrock-runtime), Claude Platform on AWS, Microsoft Foundry, and Claude Models on Google Cloud in both the Anthropic managed and the Google managed version.

*The control for depth.* Someone will ask for deeper reasoning and try the effort setting first. Under extended thinking, `budget_tokens` decides how deep the thinking goes, so edit the budget when an effort change leaves the thinking as it was. Effort still counts on Claude Opus 4.5: it shapes the whole response and works together with the budget.

*When to change the budget.* Do it between conversations and never inside one. The `budget_tokens` value belongs to the cached prompt, so a new value midway makes the cached messages miss. Our service reads the budget once when a conversation opens and reuses that number on every later request. If cache hits ever fall to zero, check first whether that value moved.